Elfcare, the Claude marketplace plugin for exploring Elfcare test results, provides four tools. Its listing gives them in this order:

```
get_image
get_marker_history
get_marker_info
get_results
```

These are the tools that come with a plugin meant for asking Claude about published health results, and the plugin's access to those results is read-only and subject to the user's consent.